The code execution tool hosts Agent Skills in Claude's Messages API: its container is the environment in which the Skills run. Agent Skills are modular bundles of instructions and optional resources, such as scripts and templates, that extend what Claude can do. Because the Skills depend on that container, a Messages API request that lists them in `container.skills` has to include the code execution tool too.